Carlos has just saved the PagerDuty connection for his support engineering team and would rather not discover during a real outage that it doesn't work. He wants a quick check today.

Claude Tag can report its own access. In a channel where the PagerDuty connector is on, Carlos starts a new thread and sends:

```text
@Claude what can you access from this channel?
```

Once the connector is live, PagerDuty appears in the list Claude returns. Two conditions matter for the test. The channel must be one where the connector is turned on, and the message should go in a new thread, since new threads pick up the connector on their own. In an existing thread, Carlos would instead ask Claude to use PagerDuty by name.